**The `selection:clear` action**

`selection:clear` is a keybinding action in Claude Code that removes the active text selection in fullscreen rendering, the CLI's research preview renderer. No key is bound to it by default. Once you bind a key to it, that key clears the selection in the normal prompt view even if it is `Esc` or another key, such as `PgUp`, that would otherwise leave the selection highlighted.